**Refused `$.tool.call` of background tools**

`$.tool.call` lets a Claude Code mod call a tool. A refused call of Bash with `run_in_background: true`, of Monitor, or of CronCreate resolves with a `deny` field instead of running the tool. In the JavaScript result shape below, `<tool>` is the tool's name and `<reason>` is why the call was refused. After the user stops a turn, the reason is `the session was stopped and nobody has sent input since`, and this handling requires Claude Code v2.1.304 or later.

```javascript
{ deny: '<tool> was not run: it starts background work, a schedule or a goal, and <reason>' }
```